Inline agents are on by default for both workflows and subagents in a `multiagent_20261001` config of the Claude Managed Agents beta. They can be turned off only when the member's `predefined_agents` list has at least one entry, because the combination below is rejected with a 400. The optional setting involved is `inline_agents`.

```json
{
  "type": "multiagent_20261001",
  "workflows": {
    "type": "enabled",
    "predefined_agents": [],
    "inline_agents": { "type": "disabled" }
  }
}
```